Sofia, a consultant who builds automations for clients, is drafting a proposal. She wants to know whether an assistant has tools for the building blocks of an automated process, such as examples, steps and triggers, and for checking a finished design. Her client uses Elastic Cloud Serverless.

The Elastic Cloud Serverless plugin in the Claude marketplace has seven tools with the `platform_workflows_` prefix:

```
platform_workflows_get_connectors
platform_workflows_get_examples
platform_workflows_get_step_definitions
platform_workflows_get_trigger_definitions
platform_workflows_get_workflow
platform_workflows_validate_workflow
platform_workflows_workflow_execute_step
```

Five of the names use "get," and they refer to connectors, examples, step definitions, trigger definitions and a workflow. The sixth refers to validating a workflow, and the seventh to executing a step. Sofia copies the last name carefully, because it has "workflow" again after the prefix: `platform_workflows_workflow_execute_step`. These seven are part of the plugin's 21 listed tools.